**A newer channel time with identical settings in Claude Tag**

A sync job may see a Slack channel's last-change time advance, fetch the channel, and find every visible setting the same. That is expected in the Enterprise-only, beta Claude Tag API, because changes invisible in responses can advance the value. Real setting edits advance it as well, whether made in Slack, in claude.ai, or by API call. Use it as a prompt to re-read. The field is `updated_at`, spelled `UpdatedAt` in C# and Go and `updatedAt` in Java and PHP.